Months into running agents on her own hardware, Ines counts hundreds of idle sandboxes left over from sessions that finished long ago. In the openshell-policy reference from `anthropics/claude-quickstarts`, nothing deletes a finished Claude Managed Agents session's sandbox, because its `/workspace` is the session's way to carry on. Stopped sandboxes therefore pile up.

The pile runs toward a limit. The audit collector, which keeps the record of connections NVIDIA OpenShell allowed or denied, holds one stream open for each sandbox that exists, stopped ones included, and the OpenShell gateway allows 1,024 on a connection.

The reference's README advises deleting old sandboxes on a schedule, using the delete command given with its demo and a filter of the operator's own. Ines has to decide what counts as old, since deleting a sandbox removes the `/workspace` its session would continue from.